Three hours into an inventory-forecasting session, a retail analyst's assistant on Claude Mythos 5.2 is carrying dozens of bulky query results that no longer matter. They have already been sent, so how can they be shed?

A client-side loop that blanks old results is the wrong tool. Under preserved thinking, the Claude API compares each `thinking` block with the conversation before it, and client-side trimming counts as an edit that invalidates the reasoning after it.

Two server-side routes do not count as edits, because the check looks at the conversation as the client sent it. Context editing offers tool-result clearing and thinking clearing. Server-side compaction summarizes the conversation instead. Tool-result clearing matches this case: the assistant keeps sending its history unchanged, and the API clears the stale query results on its side.